Instant Website by WeInc gives Claude eight tools. `instant_website` makes the site and `publish_website` puts it live. `read_website` and `edit_website` are used to change the words. `check_domain` checks whether a name is free, and `connect_domain` lets the site use a domain the user owns. The remaining two tools in the plugin's Claude marketplace listing are `my_websites` and `website_details`.